**New to Claude Code in the terminal. How do I see which commands exist, and how do I get out when I'm done?**

Both are handled by session commands, which you type inside Claude Code once it is running. To show the available commands, enter:

```text
/help
```

To leave Claude Code, enter:

```text
/exit
```

If you prefer a key combination, pressing Ctrl+D twice also exits Claude Code. The shortcut is two presses, not one, and it does the same job as `/exit`.